"Share" in the read-only copy of a moved project in standalone Claude Design lets the project's owner reduce access on Team and Enterprise plans. The owner can remove people, lower their access, or turn off the copy's link. These changes aren't available for design systems. Adding someone works differently: the owner shares the artifact in Claude, where the project moved.